The field `transparency_log_leaf_index` holds an integer: the position of an event's leaf, or entry, in the Access Transparency transparency log (beta). `GET /v1/compliance/activities` in the Compliance API includes it on `anthropic_access` and `cmek_preserve` events whenever they have a leaf, and on no other activity type. The number is assigned as the event is appended to the log. It is not one of the fields from which the leaf is built.